**How to measure the latency effect of a Claude API message thread**

A message thread lets calls after a conversation's first send only new messages to the Claude API, using the `thread` field. What it saves is the repeated upload and handling of the conversation, so the test has to be built so that this cost is visible.

1. **Turn prompt caching on in both versions.** Prompt caching skips reprocessing a repeated prefix. A thread does no caching, and the model reads the full conversation either way. The meaningful comparison is caching alone against caching plus a thread.

2. **Run whole conversations.** Use the evaluation set or the application's own timing. Each continue (a follow-up call on the thread) needs the ID of the last response, so timing isolated requests cannot exercise a thread.

3. **Confirm that the API accepted `thread`.** Before trusting any number, look at the byte size of a conversation's second request. Its size shows whether the call carried only new messages.

4. **Start the clock before the request is sent.** A timer that begins later leaves out the upload, which is the very thing the thread removes.

5. **Use production's uplink.** A test over a different connection misses the upload cost that production pays.

6. **Count large requests.** From request bytes, tally the large requests that follow each conversation's first, and report the tally beside every timing. These expose silent failures, in which the full conversation went out again.

The quantity being timed is time to first token (TTFT) as the client sees it, meaning the wait until the response begins to arrive.